**Which Haiku model lets you trade thoroughness for efficiency?**

Just one Haiku model is listed with that ability on the Claude API: Claude Haiku 5.5. The Mythos family is more broadly covered, with Mythos Preview, Mythos 5, Mythos 5.1 and Mythos 5.2, and the Fable family includes Fable 5, Fable 5.1 and Fable 5.2. Each of these models offers the ability in both the Messages API and Managed Agents on the Claude API. The ability in question is the effort parameter.